The developer of a game-level generation agent has tried several home-made phrasings to get a Haiku model to check its design with a stronger model and wants a solid starting sentence. The agent uses the advisor tool on the Claude Messages API (beta, header `advisor-tool-2026-03-01`), where the executor model doing the work can call an advisor model for strategic guidance.

Anthropic's example wording for this reminder, called the mid-conversation nudge, is shown here in Python:

```python
NUDGE_TEXT = (
    "You have not consulted the advisor yet. If the task has a non-obvious "
    "design decision or a failure mode you haven't ruled out, call advisor "
    "now before committing to an approach."
)
```

The text names two triggers: a non-obvious design decision and a failure mode not yet ruled out. Send it as its own user message after the tool results, and only when the executor has not yet called the advisor, since the first sentence states exactly that.